"Test the tunnel" closes the upgrade of an MCP tunnel in Claude Enterprise. It comes after the change has been applied, and it consists of testing the tunnel with a tool call. The step isn't done once for the whole organization. The upgrade procedure is repeated for each install of the tunnel stack (the tunnel software deployed with Helm or Docker Compose), so every install's upgrade ends with this test.